To pick a reasoning model for the core of a creative agent, one company has human evaluators score a fixed set of creative tasks blind. The comparison covers the company's own agent on different underlying models as well as other creative agents on the market, and both frontier and open models were put side by side. The company is Magnific, an AI creative platform that is multi-model by design and whose Magnific Agent is built on Claude.